Crossword constructors using a puzzle-editing app think for three or four minutes between requests. Watching the host, the developer sees the agent's sandbox shut down shortly after every reply and would like it to stay up through those pauses.

The app runs self-hosted Claude Managed Agents on Docker Compose, where `CMA_SANDBOX_MAX_IDLE` in the `.env` file sets how long a sandbox keeps running after a turn. Its default is 1 minute, which matches what the developer observes. Raising it beyond the constructors' typical pause keeps the sandbox running between requests.

Two things do not depend on this variable. Files in `/workspace` are on the session's own volume, so the next sandbox finds them anyway. And a sandbox still stops after about 1 hour, a limit that no setting changes.